A hobbyist has made a small game that runs in a web page, where a character keeps moving only while a key stays pressed. A quick tap is not enough to test it, so she needs an automated session to keep the key down for a while.

The `hold_key` action in the Claude beta Messages API's browser toolset does this. It holds a key or key chord down for a duration and then releases it. Its input type is `BetaBrowserHoldKeyInput`, and calls carry `name: "hold_key"` with `toolset_name: "browser"`.

There is no new notation to learn, because `hold_key` uses the same key names and the same "+" chord syntax as the `key` action. In that syntax "+" combines modifiers with a key, as in "ctrl+a" or "cmd+shift+p", and common names like "Return", "Tab", "Escape" and "BackSpace" are supported.